Gideon plans to have Claude Code port a large test suite overnight. On earlier attempts he set an alarm to check progress, and he would prefer to sleep and still trust the result in the morning.

For very long-running tasks, the aim is to let Claude work uninterrupted, and three approaches are recommended:

- Prompt Claude to verify with a background agent when it is done.
- Use an agent `Stop` hook for deterministic checks. A hook runs logic at a set point in the agent lifecycle, and this option is preferred for auditable workflows.
- Use the "ralph-wiggum" community plugin.

The plugin carries a warning. Community plugins such as ralph-wiggum are not reviewed or sanctioned by Anthropic, so anyone in a managed environment should check with an administrator before installing one. Gideon wants his checks to be deterministic, so he asks Claude to add a `Stop` hook.